**Decision guide: when the asset-comps Research phase ends**

The asset-comps skill in Anthropic's anthropics/life-sciences repository gives Claude rules for leaving Phase 2 (Research) and entering Phase 3, marked by `current_phase="synthesis"`. Competitors are ranked by threat level, where Levels 1–2 are marketed and late-stage and Levels 3–4 are early-stage.

**Are the coverage targets met?** Research is complete when all of these hold:
- The subject asset, against which competitors are assessed, has its efficacy, safety, and dosing and route researched or confirmed not public.
- 100% of Level 1 competitors are researched with efficacy and safety data, or those data are confirmed not public.
- At least 90% of Level 2 competitors are researched.
- Level 3–4 competitors are at least identified with a mechanism.

**Does a missing value count as researched?** Placeholders such as TBD or Unknown are forbidden for Level 1–2 efficacy and safety. The entry "Not publicly available" counts only after the canonical source has been checked and at least one search has tried to disprove the absence, as the anti-fabrication protocol and Absence_Claims in `00-research-standards.md` require. Until then the item is a gap.

**Has the budget in SKILL.md been reached?** If so, on any run, the instruction is to stop, list each competitor still short of its level under `gaps`, show the summary and move to synthesis without waiting. The skill's stated reason is that "A map with stated gaps is worth more than research with no map".

**Is a user present?** After the checkpoint, the user's answer decides, even if gaps remain. Once the user continues, `waypoints/progress.json` is updated to `current_phase="synthesis"` with any gaps recorded.

**Is the run unattended?** The phase stays at `"research"` only while Level 1 coverage is under 100% or Level 2 is under 90%, and only while the budget allows.